# Claude Design and the design-system import

Claude Design is an Anthropic product for producing visual work. Anthropic says it lets a person build a polished, on-brand deck, one-pager or prototype without being a designer. On the page for its webinar "Getting Started with Claude Design", Anthropic also states that an organization with Claude Enterprise already has Claude Design.

Anthropic's explanation of how a non-designer gets on-brand results centers on a single action: importing the company's design system into Claude Design. Anthropic describes this import as the one setup step that makes every output follow the company's brand guidelines. In its words, the step "keeps every deck, doc, and graphic on brand, with no designer in the loop."

The same webinar page gives Anthropic's view of where teams stand. Most teams, it says, fall into one of two situations. Either they don't know when to use Claude Design, or they haven't carried out the design-system import. The first is a question of judgment about which tasks suit the product, and the second is a matter of configuration. Anthropic presents the webinar, which is available on demand, as covering both situations, and it also lists a third topic: how to go from a brief to a final export.